**Q: My code switches on the stop reason of every Claude API response. Has a new value appeared that I need a branch for?**

Yes, if you use structured outputs or strict tool calls. On December 21, 2026, Anthropic announced the stop reason `schema_enforcement_failed`. On models later than Claude 5.5, a response that uses either feature can, in rare cases, stop with this value. It means that the output didn't match your schema.

Prepare before you switch models: add handling for `schema_enforcement_failed` to your code and update your SDK. Anthropic also pointed developers to its guidance on troubleshooting structured outputs and on nonstandard keywords.